# A conversation about turning Inference hooks checks off

Two Owners of a Claude Enterprise organization discussed how to pause Inference hooks, the feature that waits for their AI security server's verdict before Claude proceeds.

**Priya:** I want the server left alone during maintenance. Do I flip every switch?

**Tomas:** One is enough. **Enforce verdicts** is the main control. Turn it off and all checks stop within about a minute, while the configuration stays. Requests in flight complete under the old setting.

**Priya:** Suppose I only turn off **Check prompts and tool calls**.

**Tomas:** Then the prompt check stops, and **Validate tool calls** shows as off and can't be changed. Both are on by default. Tool call validation sends the tool calls in Claude's responses and waits for a verdict before they run. It also does nothing while **Enforce verdicts** is off.

**Priya:** And **Check files**, the beta option?

**Tomas:** That one has side effects. While on, it sends a file frame for each file that a file check covers, which isn't every upload. Switching it off turns **Send file content** off too, and the file size limit stops applying. When you switch it back on, **Send file content** remains off until you enable it again.

**Priya:** Does every organization get these choices?

**Tomas:** No. Organizations on a HIPAA-ready Enterprise plan, and a few other organization types, can't turn off **Check prompts and tool calls**. They can't use the file settings either, which don't appear for them. An organization that moves to that plan loses its file checks, and nothing on the settings page announces it.